Two web addresses hold the official Claude prices for platforms where a cloud provider runs the service and invoices the customer. The page at aws.amazon.com/bedrock/pricing/ covers Amazon Bedrock. The page at cloud.google.com/vertex-ai/generative-ai/pricing#claude-models covers Claude Models on Google Cloud (Google managed). A developer quoting a rate for either one should take it from there, as these are partner-operated platforms.